A portfolio manager opens a long report on a new stock, turns to the forecasts and finds a single line telling him to look in the spreadsheet. He had wanted the numbers on the page.

The Task 5 (Report Assembly) reference of the initiating-coverage skill, found in the equity-research plugin of Anthropic's anthropics/financial-services repository, names this as the most common mistake: taking shortcuts due to length. It says that many reports fail because they use placeholders like "details would be included here" or "see model for data" instead of actually writing or extracting the content.

Its instruction to Claude is "DO NOT DO THIS." Claude is told to write every section in full, extract every table, embed every chart and use whatever tokens are needed, tokens being the units of text that the model reads and generates.